**Removal of a workspace's clearance grant request**

The Claude Compliance API distinguishes between setting a workspace's clearance grant request and removing it. A request that was created or updated is logged as `platform_clearance_workspace_grant_request_set`. A removal is logged separately, identifying the workspace in `workspace_id` and the clearance grant type in `grant_type`. In the activities listed by `GET /v1/compliance/activities`, the removal has the type `platform_clearance_workspace_grant_request_cleared`.